**I'm new to Claude Cowork plugins. How do skills differ from subagents, and do I always have to trigger a skill myself?**

A skill is an encoded workflow, kept in a markdown file, that tells Claude how a team does something. A variance analysis skill, for instance, knows which tables to query, what to compare against, and how the CFO likes the output formatted. Manual triggering is optional: a skill can be invoked directly with a slash command, or it can be triggered automatically when Claude recognizes that it is relevant.

A subagent is an autonomous workflow that Claude runs end to end without the user watching. One example is an agent that monitors regulatory filings across jurisdictions and flags what is material to the business.